Sandboxing commands on Windows without an install step, a sandbox user or ACL changes is possible in the Anthropic Sandbox Runtime (srt) when the operating system itself enforces filesystem and network policy command by command. That requires a Windows build that has MXC's BaseContainer tier, because srt never uses the AppContainer tiers of MXC. Each command then runs in a BaseContainer. This option is the MXC backend, which is experimental and is turned on by setting `windows.backend` to `'mxc'`.